**Do I need a separate price row for every dated or regional variant of a model ID in my Claude apps gateway config? We also route through an inference-profile ARN.**

One row handles the variants if you use a built-in ID. In a `pricing.overrides` row in `gateway.yaml`, a built-in ID in `model`, such as `claude-sonnet-4-6`, covers every dated form, regional Amazon Bedrock form, or Google Cloud's Agent Platform form that the spend meter prices as that model.

Any other string works as a direct match. An alias or an inference-profile ARN in `model` matches the ID the client sent or the string the gateway sent upstream, and the comparison is case-insensitive. Each row still applies only to the upstream it names.